Two hours is how long a processed event ID stays on record in the example that guards against handling a retried Zoom webhook twice. To clean up old entries, the route schedules a timer for each event it handles, and the timer removes that ID when it fires. The code comes from `webhook-server.md` in the Zoom plugin (anthropics/knowledge-work-plugins), where the IDs are stored in a Set named `processedEvents`.

```javascript
setTimeout(() => processedEvents.delete(eventId), 2 * 60 * 60 * 1000);
```